**Q: Are the tasks I try an Agent Skill on supposed to change as it matures? I figured one set of test prompts would serve forever.**

They do change. For a newly created Skill, load it into a fresh Claude instance (called Claude B, as distinct from Claude A, which helped write it) and try related use cases. Check whether Claude B finds the right information, applies rules correctly and handles the task successfully. For a Skill that already exists and that you want to improve, give Claude B actual tasks from real workflows rather than test scenarios. Note where it struggles, succeeds or makes unexpected choices, and take those observations to Claude A for refinement.